A quality owner has to approve any customer-facing message before it goes out, including the notice that a nonconforming part has reached a customer. Claude prepares that escape notification quickly but only as a draft, since the aim is speed and not unattended sending. The requirement is the Chain 2 and Chain 5 approval gate of Anthropic's Claude for Manufacturing plugin, applied in its `ncr-writeup` skill, which regards no other output the plugin shows a person as more consequential.